**The `NOT WIRED` result**

`NOT WIRED` is the message that the Python probe `drop_block_probe.py` prints when its self-test replays a thinking block after editing the first user message and no drop is reported. The probe then exits with status 1. The result means that the preserved-thinking prefix check, which on models such as Claude Fable 5.2 compares a block's signature with the history before it, is not running for that Claude API request. Stop at this point, because any break counts collected afterward would be meaningless.

```text
NOT WIRED
```